**Q: I saw something about a new Anthropic API version. Did it actually ship, and is there help for upgrading?**

Yes. Anthropic's changelog announced that API version 2026-10-21 was out, in an entry titled "API version 2026-10-21 and new major SDK versions." As that title indicates, the API version arrived together with new major versions of Anthropic's client SDKs, the language-specific libraries such as those for Python and TypeScript, and of the ant CLI, the command-line tool. Help for upgrading exists in the form of a migration guide, which, in the changelog's words, "walks you through the upgrade" to API version 2026-10-21.